A podcast studio's show-notes generator, written in C#, has two modes: short episodes get no reasoning at all, and long interviews get a fixed allowance of reasoning tokens. The developer asks how to keep both modes on Claude Sonnet 5.6.

Neither mode carries over. Through the Messages API, Claude Sonnet 5.6 (`claude-sonnet-5-6`) accepts only adaptive thinking, in which the model itself determines when to think and how much. A request can't turn thinking off and can't set a thinking budget, and trying either returns a 400 error.

Two forms are valid. The code can leave the field out, which in the C# and Go SDKs means not setting `Thinking`, or it can send `thinking: {"type": "adaptive"}`. To treat short and long episodes differently, the developer changes the effort level in `output_config`, the only request parameter that controls how much Claude Sonnet 5.6 thinks.